**I keep scrolling a markdown table to compare my hill-climbing rounds, and I'd love to sort by score and see what each round changed. Does a view like that exist?**

It does if you have the full eval report viewer. In the `/claude-api hillclimb` loop, which improves a Claude app against a fixed eval, the full viewer writes `report.html`, and its Summary tab is exactly the per-round status table you have been reading. Open it at `report.html#tab=summary`.

The tab is sortable, and the diff drawer, which renders a round's change patch, is one click away: click a variant row. This applies to the full viewer only. With it available, a round's chat update can point to the Summary tab after the one-line headline instead of pasting the table.